**Honestly, I can't explain why my latest candidate config for our Claude agent costs less, but it does, and by a wide margin. Ship it?**

Don't ship it. An eval-driven cost-reduction search has a mechanism gate alongside its quality and cost gates, and that gate asks whether the saving arrived the way you predicted it would. A smaller bill is not enough evidence. When cost falls but the measurements show something other than the predicted cause, the result counts as an unexplained confound, and it will not survive contact with production. A cost win with the wrong mechanism is therefore a rejection, however large the saving looks. Your current configuration remains the incumbent until some candidate passes all three gates: quality band, cost margin and mechanism.